`/matter-update`, a skill in Anthropic's litigation-legal plugin (GitHub repository anthropics/claude-for-legal), logs dated events against a legal matter and forces a re-check of the matter's `materiality` field for four kinds of event. They are substantive events (new facts, a key document, a merits ruling), strategy events (a posture shift, a settlement offer made or received), risk re-assessments (severity or likelihood changed), and regulatory or enforcement developments. Whenever an update falls into one of these groups, the skill instructs Claude to always prompt and not to let the user move on without an explicit answer.